**So I've got translation going in my Zoom Windows SDK app, but I'd also like the words as the speaker said them, in their own language. What turns that on?**

Use `IClosedCaptionController::EnableReceiveSpokenLanguageContent(true)`. In the Zoom Meeting SDK for Windows, this enables receiving the original spoken-language content of live transcription. The Zoom plugin's example in Anthropic's `knowledge-work-plugins` repository makes it the last call when starting transcription with translation, after setting the spoken and translation languages. The example's event listener handles original, untranslated messages in `onOriginalLanguageMsgReceived`. Here `g_captionController` points to the `IClosedCaptionController`, and the returned `SDKError` is checked for success.

```cpp
SDKError err = g_captionController->EnableReceiveSpokenLanguageContent(true);
if (err != SDKERR_SUCCESS) {
    std::cerr << "Failed to enable spoken language content: " << err << std::endl;
}
```